A nonprofit's communications manager has two requests for the Owner of its Claude Team plan. She wants to put a link to an annual report page in a newsletter, and she wants two named board members outside the organization to see a draft budget doc.

Both items are Claude artifacts, and each request depends on its own setting. External sharing lets users publish an artifact that anyone outside the organization can open with a link, which suits the newsletter. Email invitations outside the organization let users invite named people to a specific artifact, which suits the board members. Because the two settings are separate, the Owner needs to check both.

Email invitations aren't available for Education and K-12 organizations.